Sofia wrapped her whole background summarizing job in a lock, so any other code in her travel-planning assistant that needs the lock waits for a full Claude API call.

`_background_memory_update` in the Claude Cookbook recipe "Session memory compaction" (Anthropic Python SDK, `claude-sonnet-4-6`) holds its `threading.Lock` only to read shared state and to write results back. The calls that create or update session memory, the stored conversation summary, run unlocked:

```python
try:
    with self._lock:
        current_session_memory = self.session_memory
        last_index = self.last_summarized_index
    if current_session_memory is None:
        new_memory = self._create_session_memory(messages_snapshot)
    else:
        new_messages = messages_snapshot[last_index:]
        if not new_messages:
            return
        new_memory = self._update_session_memory(new_messages)
    with self._lock:
        self.session_memory = new_memory
        self.last_summarized_index = snapshot_index
        self.tokens_at_last_update = current_tokens
        self.last_update_time = time.time()
except Exception as e:
    print(f" [Background] Error updating memory: {e}")
```

`messages_snapshot` is a copy of the conversation, `snapshot_index` its length, and `current_tokens` the context size at that moment. With no new messages since the last summary, the method returns early. Exceptions are caught and printed.